Cut-off text and overlapping elements are problems a user can address before Claude builds a presentation. The request can tell Claude to keep text sizes conservative and to check the slides for overlap. The same passage can cover taste: a tone suited to the audience ("clean and professional, but not sterile"), premium fonts rather than defaults, and brand colors. These instructions form the design direction of a Claude deck prompt.